A technician dissociated a fragile tissue, and many cells broke open before loading. Her droplet-based single-cell data now shows a lot of background RNA, and she wants to clean out signal that came from the broken cells.

The step she needs is ambient RNA correction, which removes contamination from lysed cells. The scverse QC guidelines in the single-cell-rna-qc skill, part of Anthropic's bio-research plugin, recommend it when droplet-based data has high background RNA. They name three tools for the job: SoupX, CellBender and DecontX. The skill's own QC workflow does not include this correction, so she has to run one of those tools separately. The same guidelines also suggest considering more stringent cell filtering, meaning lower median absolute deviation (MAD) thresholds, when high ambient RNA contamination is suspected.